**Worked example: a 40-line request from a quiet customer**

Suppose an estimator asks Claude to build a quote using the quote-build skill from Anthropic's Claude for Manufacturing plugin. The intake form has 40 lines, and its `inquiry_state` is `stale`.

*The inquiry state.* Under the skill, `stale` means only that the customer stopped answering open questions. It does not block and is never read as declined; it is an axis separate from the bid decision. The options are to quote with exclusions naming those questions or not to quote. Had the state been `superseded`, the inquiry would be blocked and the later revision quoted instead.

*Line 12 has no material.* A line lacking a quantity or a material is refused, and it is listed as blocked with the reason. The rest go forward, so the target is 39 prices and one question rather than silence.

*Line 20 has no geometry estimate.* In Chain 1 it still needs Gate 3, the estimator's confirmation of the operation list and tolerance reading. An intake form was loaded (a running `rfq-to-quote` has the same effect) and no Gate 3 entry names the line at this revision, so Claude shows both items and stops, with no hours or price for line 20 in that turn. The estimator's earlier yes to the bid does not satisfy the gate. The new yes goes in `gates_passed`, using the routing's revision if the line has none. A later price counter on the released quote would not ask again.

*Comparables.* Claude searches the same part number first, then similar parts by material, process and size, showing why each job compares and how this one differs, because the estimator needs the differences. For a line with no comparable, Claude says so and gives no confident number.